Two texts with the same number of characters, written in different languages, need not be the same length in tokens (the smallest units a language model works with). One text sent to two Claude models can also differ: Claude 4.7 and later models and Claude Mythos Preview produce approximately 30 percent more tokens than earlier models do. Because both language and model affect the ratio, no single conversion applies across Claude. The exact number comes from token counting, run with the model your application will use.